**I read that self-hosted Claude sandboxes reject session resources. So memory stores are out too?**

Memory stores are the one resource type that does work. Self-hosted sandboxes in Claude Managed Agents (beta) support `memory_store` resources only. The 400 error you read about is triggered by `file` or `github_repository` resources, and its message mentions `resources` in general, which makes it sound broader than it is.

Using memory stores on your own infrastructure involves some work on your side. You prepare the host, configure sync, and handle two situations: read-only stores and conflicts. Anthropic stores the memory stores themselves. Your worker downloads them when it claims the session, and the sandbox holds a copy for that session.